**Self-test: predict the Claude API's response**

Each item concerns the prefix check, which verifies that `system`, `tools` and earlier messages are unchanged since a model with preserved thinking produced a thinking block. "The header" is the beta header `thinking-binding-controls-2026-08-01`, which adds an `input_transformations` array to responses and enables the setting `thinking.block_binding.prefix_mismatch_behavior`.

1. A new conversation opens on Claude Opus 5.6 with the header, adaptive thinking and `"drop_block"`. How many transformations come back?
2. A request sets `prefix_mismatch_behavior` while thinking is `"between_tools"`.
3. A storage layer returns a Claude Sonnet 5.6 conversation with its JSON keys sorted alphabetically, and one `cache_control` marker has moved.
4. Midway through a Claude Fable 5.2 conversation, code adds a tool marked `defer_loading: true` that nothing mentions.
5. A tester edits `system`, sends the conversation to Claude Haiku 5.5 with the header and the setting unset, and receives a 200 with an empty `input_transformations`.

**Answers**

1. None. An opening turn has no earlier thinking to send back, so the array is empty.
2. A 400 error, whichever model is called. The setting can't accompany thinking that is off, and both `"disabled"` and `"between_tools"` count as off.
3. Neither difference fails the check. Parsed JSON is compared, not its text, and cache markers only say where to cache.
4. The addition isn't a change. Until something refers to that tool, it's absent from Claude's context.
5. Nothing was learned. An empty array means that no block failed, so the tester should verify that the conversation really contains a thinking block from Claude Haiku 5.5 and then repeat the test.